Twelve months is the short term proposed as a fallback when a counterparty insists on keeping an employee non-solicitation clause in an NDA, and the clause is then also confined to targeted solicitation rather than general recruitment. The first move, however, is to strike the clause altogether, on the view that such provisions fit employment agreements, M&A agreements or specific commercial agreements and have no place in NDAs. This is the standard position and redline approach set out in `triage-nda`, a skill of the Legal plugin in Anthropic's knowledge-work-plugins repository.